**Q: My context breakdown in the TypeScript Agent SDK has a row called `mcp_instructions`. I never wrote any instructions for MCP. What is it counting?**

That text comes from your connected MCP servers, not from you. An MCP server can supply usage notes, called MCP server instructions, and Claude Code adds those notes to the session's context. `getContextUsage()`, a method on the Query object that `query()` returns, reports per-category token totals in its `categories` array, and the `mcp_instructions` row is the total for these server-supplied notes. The row is missing when no connected server supplies instructions. You recognize it by its `id` field, which requires Agent SDK v0.3.304 or later.